**How to connect Benchling to Claude and run a first study comparison**

A connector links Claude to an outside service so that it can work with data stored there. The Benchling connector is the one that pulls data directly from a Benchling workspace. Because it is a remote connector, it works in Claude on the web.

1. Open Claude on the web.
2. Go to Customize → Connectors.
3. Connect the Benchling connector.
4. Sign in with your Benchling account.

Once the sign-in is complete, three kinds of material become available to Claude: your electronic lab notebooks, your experimental protocols, and your study data.

The first message should do two jobs. It names the studies to be compared, and it says what you want to learn about them. This prompt covers both for a pair of studies called ST042 and ST043:

```
Summarize the study designs for ST042 and ST043 and how they're different, including a table indicating key differences. Link all my notebook entries and sources.
```

Each clause has a purpose. The study names identify what Claude should look up in Benchling. The request to summarize the designs and explain how they differ sets the question that the answer should address. Asking for a table fixes the format in which the differences appear, and the last sentence asks for links to the notebook entries and sources behind the summary.

To reuse the prompt, replace ST042 and ST043 with the names of studies in your own workspace, and adjust the question to match what you need to understand about them.